**Q: When drafting a template that business teams will read, shouldn't I load it with formal legal terminology so it sounds authoritative? I'm using Anthropic's legal plugin.**

The plugin advises otherwise. The Template Creation Guide in the legal-response skill (`/legal-response`) of Anthropic's Legal Productivity Plugin says to write in clear, professional language and to avoid unnecessary legal jargon for business audiences. Plain wording does not reduce the required content. The same drafting step says a template should include all legally required elements and add placeholders for all variable content, such as `{{requester_name}}`. If the template is for email use, it should also include a subject line template.